# Troubleshooting: a 400 after disabling `inline_agents` in Claude Managed Agents

**Symptom.** A Python call that creates a Claude Managed Agents (beta) agent with the `multiagent_20261001` type fails with a 400. The block looks like this:

```python
multiagent={
    "type": "multiagent_20261001",
    "workflows": {"type": "enabled", "inline_agents": {"type": "disabled"}},
    "subagents": {"type": "enabled", "inline_agents": {"type": "disabled"}},
}
```

**Cause.** Inline agents are agents defined on the fly rather than created ahead of time. The setting appears in two places and defaults to `{"type": "enabled"}` in both. Under `workflows`, disabling it stops a workflow (the program a run executes) from defining its own agents, and `workflows.predefined_agents` must then contain at least one agent. Under `subagents`, the enabled setting lets the agent delegate to agents it defines itself; once it is disabled, the roster in `subagents.predefined_agents` must contain at least one agent. The block above breaks both rules, and either empty list is enough to produce the 400.

**Fix.** For each member with `inline_agents` disabled, add a `predefined_agents` list with one or more agents, or set `inline_agents` back to enabled. The roster is written `subagents: {"type": "enabled", "predefined_agents": [...]}` and is otherwise optional. The workflow list is written `workflows: {"type": "enabled", "predefined_agents": [...]}`. Each list holds up to 20 entries, and both accept the same entry forms.

**If the error persists after filling the roster.** A populated roster does not satisfy the `workflows` rule. Workflow runs ignore the roster and use only `workflows.predefined_agents` plus agents the workflow defines, so the second list has to be filled separately.

**Platform check.** Amazon Bedrock takes only the `coordinator` type for `multiagent`, so this block is not valid there in any form.